`class_uid * 100 + activity_id` is the formula that produces `type_uid` for every Anthropic Compliance API Security posture activity mapped to Open Cybersecurity Schema Framework (OCSF) 1.6.0. No activity field is copied into `type_uid`. For `org_security_control_attestation_updated` activities, `class_uid` is `3004`, so the results by `action` are `300401` for `attested`, `300403` for `changed` or `renewed`, `300404` for `cleared`, `300411` for `lapsed`, and `300499` for anything else.